**Planning capacity for traffic that customers pay for**

When you estimate whether your Claude API rate limits can carry your product's load, include the requests that customers fund. Those requests run in your organization even though the charge goes elsewhere, so your rate limits govern them. Your usage tier, the models your organization has access to, and your service tier apply to them as well. This holds for every request billed through Linked billing, the Claude Platform OAuth beta feature in which a customer's own Claude organization pays for usage in your product.